"Which HTTP library do I have to pick, and who manages the connections?" asks a developer who is adding Claude-written captions to a Ruby photo-gallery service. He has already opened a file for a small class that would keep connections around between calls to the Claude API.

The Anthropic Ruby SDK, the `anthropic` gem for Ruby 3.2.0 or higher, has settled both questions. Its HTTP transport, the layer that sends requests over the network, is `net/http` from Ruby's standard library. Connection pooling is done through the `connection_pool` gem. He can delete the small class, create a client, and send requests through it:

```ruby
anthropic = Anthropic::Client.new

message = anthropic.messages.create(
  max_tokens: 1024,
  messages: [{role: "user", content: "Caption a photo of a foggy harbor."}],
  model: Anthropic::Model::CLAUDE_OPUS_5_6
)
```